**In a multiagent Claude Managed Agents session, can I give each subagent its own spending allowance?**

No, per-thread caps don't exist. A multiagent session has one session budget, a hard cap on cost at public list rates, and all threads draw on it together. Two details remain specific to each thread. First, threads pause independently: the platform checks the shared total before each model request and pauses the thread making it if the cap has been reached. Second, each thread's consumption is priced at the model that served that thread, so a session mixing models adds up tokens at several list prices toward the same cap.